**Pre-flight checklist before a long eval run**

*My Claude eval runner already saves rows as cases finish and resumes cleanly. Anything else before I launch the big run?*

Check for four more properties:

- **A hard per-case wall-clock ceiling**, independent of stream activity, since a hung stream can send keepalives indefinitely. It frees the slot but can't abort the request.
- **Jittered backoff on 429/overloaded errors**, with capped attempts and retry counts recorded.
- **Explicit case-retry semantics**, stating which attempt's grade, transcript and usage are kept. By default, passing only on retry is a fail.
- **A failure class on every failed attempt**: refusal, harness-or-serving error, timeout or genuine failure.

Add them before launching. All four are cheap to build up front and expensive to discover missing mid-run.